# Troubleshooting: a Claude project switched into or out of RAG mode

**Applies to:** projects in Claude on the Pro, Max, Ultra, Team, and Enterprise plans. RAG (retrieval augmented generation) is the mode in which Claude searches a project's uploaded content for relevant information.

**Symptom: a RAG indicator appeared, and nobody turned it on.**
This is expected. RAG activates automatically when the project knowledge approaches or exceeds the context window limit, and a visual indicator then shows that the project is RAG-enabled. No setup or configuration is involved.

**Symptom: Claude now runs a search tool when answering.**
The project knowledge search tool is the main visible difference in a RAG-enabled project. Claude uses it when it needs to find relevant information in the uploaded content. The usual actions remain: uploading documents, images, and other files, asking about the project knowledge, referencing specific documents or information, and adding or removing content at any time.

**Symptom: the project stopped using RAG after files were removed.**
When project knowledge drops below the context window threshold, Claude can automatically convert the project back to context-based processing, also called in-context processing.

**Symptom: you want to choose the mode yourself.**
Activation is handled automatically and follows the size of the project knowledge; it is not something the user sets. Projects use in-context processing when possible, for optimal performance. A small project that shows no RAG indicator is therefore working normally, and it will move to RAG if its knowledge grows toward the limit.